**Q: We use OpenTelemetry. Can traces from our Python app connect to what the CLI subprocess does when the Claude Agent SDK launches it?**

Yes, distributed tracing was added in version 0.1.60 of the Claude Agent SDK for Python. That release propagated W3C trace context, in the form of `TRACEPARENT` and `TRACESTATE`, to the CLI subprocess. The result was SDK and CLI traces connected end-to-end.

One condition applies: the context is propagated when an OpenTelemetry span is active, so run your SDK calls inside a span. OpenTelemetry support is also optional, and you install it through the `otel` extra:

```
pip install claude-agent-sdk[otel]
```